# Decision guide: which Claude Code version covers what you need?

Use this table when choosing a minimum Claude Code version for a team or checking whether an older installation has a feature. The command `claude --version` prints the installed version.

| You want to | Release that delivered it | What it introduced |
|---|---|---|
| Delete tasks | 2.1.20 (January 27, 2026) | Deletion through the `TaskUpdate` tool |
| Use `/copy` | 2.1.20 (January 27, 2026) | The command became available to all users |
| Announce PRs in Slack | 2.1.20 (January 27, 2026) | The `/commit-push-pr` skill posted PR URLs to Slack channels automatically |
| Customize spinner verbs | 2.1.23 (January 29, 2026) | The `spinnerVerbs` setting |
| Resume by pull request | 2.1.27 (January 30, 2026) | The `--from-pr` flag |
| See real limits in size errors | 2.1.31 (February 4, 2026) | Messages showing 100 pages and 20MB |

Three rows carry details that affect the choice.

The Slack posting was conditional. It happened only when configured via MCP tools, so upgrading alone did not produce Slack messages.

The `--from-pr` flag resumed sessions linked to a specific GitHub PR, identified by number or by URL. The link itself was made automatically, from 2.1.27 onward, when the PR was created with `gh pr create`.

The 2.1.31 entry was an improvement to wording. It applied to the PDF and request size error messages, which began stating the actual limits.

A team that wants every row needs 2.1.31 or later, while one that only needs the PR resume flag and the earlier rows can set its minimum at 2.1.27.